**Worked example: reviewing a Claude Cowork request**

Suppose a security lead at a company on an Enterprise plan finds that Claude Cowork is the agent use case with the most internal pressure. She follows the three starting points in the CISO guide to agentic AI by Jason Clinton, Anthropic's Deputy CISO.

First, she runs the request through the guide's four questions, looking for the conditions under which she would approve it rather than a verdict. She also writes down what counts as untrusted content, which sets the trust boundary. Then she takes the guide's seven requirements to her identity provider, her SIEM and the agent vendor and asks which ones they can show working in her stack today.

On telemetry, she notes that Claude Cowork's OpenTelemetry output contains prompt content by default, unlike Claude Code, where it is opt-in. The guide's advice is that any retention or privacy opinion on prompt content in the SIEM should be settled before the stream goes on.

For the off switch, she maps three layers into the incident response plan:

- **One integration:** per-connector controls (Enterprise plans) disable its write operations and leave the rest untouched.
- **Specific groups:** role-based access control (Enterprise plans) pulls their access while other groups keep running.
- **Everyone:** a single toggle in Organization settings disables connectors for every user simultaneously, including active sessions.

Clinton ties practice on low-risk agents to readiness for high-autonomy ones. Agents with their own accounts and multi-day workstreams already run inside Anthropic and other organizations with tools like Claude Tag, and he says they need the governance applied to people: identity, least privilege, monitoring, and an insider-risk program that can respond in minutes.